Context gathering is the seventh slash command pattern in the command-development skill of Anthropic's plugin-dev plugin for Claude Code. It lists git commands and the Read tool under `allowed-tools`, then places bash output and @ file references ahead of the analysis instruction:

```markdown
---
allowed-tools: Bash(git:*), Read
---

Context: !`git status`
Files: @file1 @file2

Analyze...
```

The skill gives informed decision making as the purpose of this pattern.